**Where the multiagent roster is, and where it is not**

Looking for the multiagent roster on a Managed Agents session thread in the Claude API's beta sessions endpoints will not find it, because the roster has to be read from `Session.agent`. What the thread does offer is the resolved definition for that single thread: identity (`id`, `version`, `name`, `description`), configuration (`model`, `system`), capabilities (`tools`, `skills`, `mcp_servers`) and `execution_identity`. These fields appear in the thread's `agent` object when it has `type: "agent"`, the `BetaManagedAgentsSessionThreadAgent` variant.